Customers keep emailing a heating supplies seller to ask whether an item will suit their home and how many come in a pack. His one-line product blurbs answer neither question.

The catalog refresh in the `seo-ai-visibility` skill, part of Anthropic's Small Business plugin, gives rewritten descriptions a fixed order. The first sentence says what the product is and who it is for. Specifics come next: dimensions, compatibility, what is in the box and how long it lasts. Anything genuinely distinguishing goes last. The skill's sample description reads:

```
MERV 13 pleated filter for standard 20x25x1 furnace and AC returns. Catches
pollen, dust, pet dander, and smoke particles down to 0.3 microns — the
grade most allergy sufferers want. Six filters, about a year of coverage
at the recommended 60-day change. Fits most residential systems built
after 1995; measure your existing filter before ordering.
```